**`UnsupportedRequestBehavior` and its variants by language**

`UnsupportedRequestBehavior` is the Go and C# name of the SDK thread helper setting that sends a conversation without `thread` when a message thread (Claude API beta) still returns 404 right after a replay. Both the option and its value are spelled differently across the SDK languages:

| Language | Option | Value |
| --- | --- | --- |
| Go | `UnsupportedRequestBehavior` | `BetaMessageThreadUnsupportedRequestBehaviorContinueUnthreaded` |
| C# | `UnsupportedRequestBehavior` | `ContinueUnthreaded` |
| Java | `unsupportedRequestBehavior` | `CONTINUE_UNTHREADED` |
| TypeScript, PHP | `unsupportedRequestBehavior` | `continue_unthreaded` |
| Ruby | `unsupported_request_behavior` | `:continue_unthreaded` |